Two files named CLAUDE.md play different roles in setting up the `product-legal` plugin from anthropics/claude-for-legal, Anthropic's GitHub repository. The one at `${CLAUDE_PLUGIN_ROOT}/CLAUDE.md` is the template that supplies the section scaffold. The finished practice profile goes to `~/.claude/plugins/config/claude-for-legal/product-legal/CLAUDE.md`, with any missing parent directories created along the way. Writing that second file is the job of the plugin's `cold-start-interview` skill.